The owner of a two-person online shop answers every customer message herself. She has no ticketing system, wiki, issue tracker or customer database, and she doubts that a tool built for support teams can do anything for her.

Anthropic's Customer Support plugin still functions in that position. When it has no support platform, knowledge base, project tracker or CRM connection, it asks the user to provide context manually. It also offers frameworks and templates that the user can fill in with their own data. So the shop owner can run a command such as `/triage` or `/draft-response`, type in the customer's background when asked, and complete the templates with her own details. Should she adopt any of those four systems later, she can connect them through her Claude settings for the richest experience.